**If I use the Zoom RTMS SDK, do I still have to write all the handshake and heartbeat steps myself?**

No. The RTMS lifecycle flow document in the partner-built Zoom plugin (anthropics/knowledge-work-plugins repository) lays out the flow from the start webhook through the signaling and media WebSocket handshakes, the client-ready message, media data, heartbeats and teardown. It then points to two ways forward. Its note on the SDK Quickstart reads "SDK handles all this automatically". The other path is the manual WebSocket approach, where you implement the whole flow yourself, and the document lists a Manual WebSocket guide with "Full implementation code" for it. Writing out each step by hand applies to the manual route.